Amazon CloudWatch Omni is one of Anthropic's partner platforms for OpenTelemetry tracing with the Claude API and the Anthropic SDK. It accepts Claude traces through the OpenTelemetry Protocol (OTLP), where a trace is the full record of one request through a system. Its stated use covers four activities for agents: building them, observing them, evaluating them, and optimizing them.